**Our p90s stay high for ages after a spike has actually ended. Does the oncall-kit weather example deal with stale trailing-window numbers?**

It does, through what it calls a backlog discount. In the fictional `weather-week.md` log in anthropics/oncall-kit, at Wed 09:40 the decline-rate p90 is still elevated because Tuesday's spike is draining through the trailing window, while the current-health signals are all green. The weather routine, which posts status updates to the on-call channel, sets `backlog_discount_applied=true` and caps its mood, the overall health label, at `partly_cloudy`.

That flag flipping fires gate 6, one of the routine's posting conditions, so the routine posts with the trigger "elevated numbers are backlog, not live". Both conditions hold in the example: lingering trailing-window elevation from an earlier spike and green current health.